**Store Manager for Horoshop by MakeBox: An Overview**

Store Manager for Horoshop by MakeBox is a plugin in the Claude marketplace for people who sell through a Horoshop (Хорошоп) online store. Its listing says that a seller can manage the store from chat, and it states the condition on which this happens in one sentence: "You approve every change."

The listing describes a scope that spans both the order side and the catalog side of a shop. On the order side are orders, their statuses, payments and tracking numbers, which the listing also gives under the abbreviation ТТН. On the catalog side are products, prices, discounts, sales and stock. The plugin also handles price list import, sales reports and catalog audits, and it covers product descriptions with SEO (search engine optimization) in two languages, Ukrainian and Russian.

Several named components make up the plugin. A connector called Makebox Horoshop connects to ua.makebox.ai. Skills, each aimed at one kind of job, include check-catalog, check-payments, connect-horoshop, control-stock, import-price-list and manage-catalog.

One further component, makebox-horoshop-manager, has a broader description than any single skill. According to the listing, it runs a seller's own Horoshop store from chat. Its work includes reviewing the day, processing orders and tracking numbers, keeping prices, stock and the catalog in order, and preparing sales and purchase lists.